On Friday, an operations analyst at a solar installer stopped the daily quote follow-up job for an hour, then resumed it. On Monday a developer changes one sentence of its opening message, and `ant apply` refuses.

The job is a deployment, declared as a Markdown file in `deployments/`, and `ant apply` counts its pause state as an edit made outside the files. A pause, an unpause, or an automatic pause by the server after a failed run all trigger the refusal if they happened since the last apply. Resuming the job therefore did not reset anything.

The developer confirms that nobody changed anything else, because `--force` would overwrite those changes too, and then uses the flag for this single run:

```bash
ant apply --force
```

The flag clears the refusal only. Had the deployment still been paused, it would remain paused afterward.